To save time, a developer at a choir-and-orchestra scheduling app considers dropping the client spreadsheet into a coding assistant and asking which organizations qualify for no-retention service.

Claude Code can help, but by writing the code for the zero data retention (ZDR) eligibility check, without seeing the data. Names of end customers (the platform's own customers) and Anthropic's eligibility list must never be pasted into it.

First, update Claude Code:

```bash
claude update
```

Then, in the repository that builds the app's requests, run this prompt:

```text
/claude-api customer-zdr-eligibility
```

Three setups prevent the prompt from working: Claude Code running through a cloud platform, Claude Code running through a Claude apps gateway, and telemetry being off. If any of them applies, the developer can't use the prompt in that setup.